**How Claude Code guards deletions that Claude runs through PowerShell**

A deletion issued from PowerShell is not judged against the same list as a Bash `rm`. Claude Code keeps a critical-path list for `rm`, and it runs a distinct set of checks for deletion commands when the PowerShell tool is enabled. Five commands fall under that distinct set: the PowerShell command `Remove-Item`, plus `rd`, `rmdir`, `del` and `erase`, which are built into `cmd`. To predict how one of these commands is handled, look at the PowerShell checks rather than the `rm` list. The check covering the `cmd` built-ins arrived with a version requirement of v2.1.283 or later.